An aquarium's maintenance assistant runs on a small server that restarts every night. On restart, the client jumps to the newest events. It also builds its daily log only from the agent's message events. Both shortcuts were written for sessions without async tools.

In a Claude Managed Agents (beta) session with async tools, where the agent keeps working while its tool calls run, both need to change. First, the client can't depend on an `agent.message` event for all of the agent's text, so the log may be incomplete. Second, skipping earlier events hides calls that the agent made while the client was away, and the client still has to answer those calls.

To reconnect safely, the client records each call's ID before starting it and its result before sending it, in storage that outlives the client process.